# Field reference: error and refusal fields for async tools, by SDK language

Clients of Claude Managed Agents (beta, header `managed-agents-2026-04-01`) read three fields to understand what went wrong in a session with async tools, the mode in which scripts started by the agent make its tool calls.

| Field | Java, PHP | C#, Go |
| --- | --- | --- |
| `is_error` | `isError` | `IsError` |
| `retry_status` | `retryStatus` | `RetryStatus` |
| `stop_details` | `stopDetails` | `StopDetails` |

**`is_error`.** To close a call, the server writes a result with this field set to `true`. Look for it on `user.custom_tool_result` when the call was to a custom tool, on `agent.mcp_tool_result` for an MCP tool, and on `agent.tool_result` for a built-in tool.

**`retry_status`.** A `session.error` event whose `retry_status` has the type `exhausted` is called an `exhausted` error. Not every one is a stop, because some of them end the thread's scripts outright. On the primary thread, several stops are mild toward open scripts: `tool_use_limit_reached_error`, `compaction_limit_reached_error`, `billing_error`, and other `exhausted` errors from a model request. After any of these, new calls can run, and your next message leaves scripts open, so the agent may read it while they work. A `billing_error` adds one catch, since the `auto` permission policy can deny a call because of it.

**`stop_details`.** Refusals surface here, and only on idle events. An `end_turn` idle event includes the refusal only when it came with a category or an explanation, while a `requires_action` idle event includes it either way. No event reports a refusal while a script is working, and none ever does if the agent reads a message first. The same refusal can recur on idle events until the next model request, so repeats are not new refusals.